**Keeping track of many Claude Code sessions**

Knowing when one of several parallel Claude Code sessions is waiting for you is the job of terminal notifications, which Anthropic's Claude Code team recommends enabling. For moving quickly between git worktrees, the team suggests shell aliases like `za`, `zb` and `zc`. Giving the worktrees names and color-coding the terminal tabs helps tell them apart. Log reading and queries often get a worktree reserved for them, which many engineers keep as their "analysis" worktree.